Dana's Windows PC has 32 GB of memory, and her Intel Mac has just as much. She lets Claude analyze climate records on both and notices that the code seems confined to a small share of each machine and can't see her other files.

This is the default for Claude Science on a Mac or Windows PC. To help protect the computer, code runs in a virtual machine, separate from other software and from files you haven't added. Unless you raise its limits, the virtual machine uses up to 4 processor cores and 4 GB of memory, or up to 8 GB when the computer has more than 16 GB.

Intel Macs and Windows on Arm PCs are exceptions and always default to 4 GB. Dana's non-Arm PC gets up to 8 GB, while her Intel Mac gets 4 GB.